**Promising techniques that Anthropic did not yet recommend for every workload**

Certain computer and browser use patterns add complexity or cost and may repay it only on particular kinds of work. Anthropic had been testing such patterns in its own implementations and, on May 13, 2026, shared them so that developers building on Claude could try them, while stopping short of a blanket recommendation and warning that the advice would likely change quickly. Batch tools (`computer_batch` and `browser_batch`) and the beta advisor tool both fell into this group, which Anthropic labeled experimental settings.